**Where is the switch that lets developers sign in to our org from Claude Code, and can I try it on one team first?**

In the Enterprise Admin Console, the switch is **Allow sign-in from Claude Code in terminals and IDEs**, and starting with a pilot group is recommended.

* **Pilot group** (if your organization has a parent organization): go to **Organization settings > People > Permission policies**, open the group's policy, turn on the switch in the **Claude Code** section, and click **Save changes**.
* **Everyone**: go to **Organization settings > Products > Claude Code**, turn on the switch, and click **Save changes**.

If you can't use a group, choose a few developers as your pilot. A gateway or Amazon Bedrock proxy whose sign-in flow is `broker` follows a different procedure.